**One run of the corporate-legal `tabular-review` skill, in order**

The `tabular-review` skill, part of the `corporate-legal` plugin in Anthropic's `anthropics/claude-for-legal` repository, gives Claude eight steps for producing a table with one row per document and one column per data point.

1. **Load context.** Claude reads the practice profile at `~/.claude/plugins/config/claude-for-legal/corporate-legal/CLAUDE.md` for diligence structure, materiality thresholds and house format preferences. On a specific deal it also loads `deals/[code]/deal-context.md` from the same directory, and it picks up an existing `.review-schema.yaml` if the user has one.
2. **Confirm the job.** The documents, the columns and the destination of the output are settled with the user.
3. **Build the schema.** Claude writes a typed schema to `.review-schema.yaml` and confirms it with the user.
4. **Sample.** A trial covers 3–5 documents, after which Claude adjusts the schema and confirms again.
5. **Fan out.** One sub-agent per document runs in parallel. Each cell holds four things: a value, a state, a verbatim quote and a location.
6. **Normalize.** A normalization pass flags outliers and inconsistencies.
7. **Write the output.** Claude asks whether the user wants `.xlsx` or Google Sheets. Whatever the answer, a `.csv`, a `_sources.csv` and a markdown version are always produced, with a work-product header.
8. **Summarize.** The closing summary states the verification workload as per-column counts of `not_present` cells (the clause is not there), `unclear` cells (something is there but cannot be confidently classified) and `needs_review` cells (a human must make the call). It also lists the flagged columns, says where the files are, and reminds the user that every cell is a lead, not a finding.